**Does code execution always return the bash result block?**

*I believed `BashCodeExecutionToolResultBlock` was the only type to handle. Why does the Anthropic Go SDK have `CodeExecutionToolResultBlock` as well?*

The second type can appear when another tool in the request lists code execution in its `AllowedCallers`, which `web_search_20260209` and later versions do by default. In that setup the output may come back as `CodeExecutionToolResultBlock` instead. It has the same `Content.Stderr` and `Content.ReturnCode`, and it has `Content.Stdout` unless the result is encrypted:

```go
case anthropic.CodeExecutionToolResultBlock:
    switch b.Content.Type {
    case "code_execution_result":
        fmt.Println(b.Content.Stdout, b.Content.ReturnCode)
    case "encrypted_code_execution_result": // no readable stdout
        fmt.Println(b.Content.Stderr, b.Content.ReturnCode)
    default:
        fmt.Println("error:", b.Content.ErrorCode)
    }
```

Put this case beside the bash one in your `switch b := block.AsAny().(type)` statement, since either block type can arrive.